**One run of a Windows meeting bot, from joining to shutdown**

Consider a bot built on the Zoom Meeting SDK for Windows that joins a meeting outside its own account and captures raw video. The stages below draw on the Windows Meeting SDK reference in the partner-built Zoom plugin, a Claude plugin for planning, building and debugging Zoom integrations in `anthropics/knowledge-work-plugins`.

**Stage 1, before joining.** The reference warns that, beginning March 2, 2026, an app joining a meeting outside its account must be authorized. Because this app is a bot, the recommended choice is the App Privilege Token (OBF), supplied as `app_privilege_token`. The other two options are the ZAK token, or Zoom Access Key, supplied as `userZAK`, and the On Behalf Token, `onBehalfToken`, which is meant for specific use cases.

**Stage 2, entering the meeting.** The bot makes sure its status is `MEETING_STATUS_INMEETING`, since not being in the meeting is one of the two listed causes of a failed video subscription.

**Stage 3, recording and subscribing.** Missing recording permission is the other cause. Raw recording comes first through `StartRawRecording()`, permission is checked with `CanStartRecording()`, and the subscription happens only once recording has started.

**Stage 4, shutting down.** The reference's cleanup function, `CleanSDK()`, works in three steps. It calls `unSubscribe()` on the video helper and then the audio helper. Next come `DestroyAuthService(authService)` and `DestroyMeetingService(meetingService)`. The final call is `CleanUPSDK()`. Each pointer gets a null check beforehand and a reset afterward, in this shape:

```cpp
if (videoHelper) {
    videoHelper->unSubscribe();
    videoHelper = nullptr;
}
```